When the schemas in a Claude structured outputs request add up to more than the API can efficiently compile, the request fails and the schemas need to be simplified. Combined complexity is what matters, measured against internal limits on the compiled size. The failure arrives as an HTTP 400 error carrying the text `Schema is too complex for compilation.`